**Skipped refreshes before a `name@marketplace` install**

A `name@marketplace` plugin install in Claude Code normally refreshes the named marketplace's catalog first. Claude Code skips that refresh when:

- the marketplace was added from a local `file` or `directory` source, or is defined inline in settings with a `settings` source
- a seed directory supplies the marketplace
- the marketplace was refreshed within the last 30 seconds
- `CLAUDE_CODE_DISABLE_NONESSENTIAL_TRAFFIC` is set
- managed settings block the marketplace, in which case the install is refused as well